**Forum answer: "Can I reuse what we already have in Cloud KMS for Claude CMEK?"**

*Question.* We have a key ring in a location other than `us-east5`, and a key inside it. Must I rebuild both to use customer-managed encryption keys (CMEK) with Claude?

*Answer.* No. The key ring can stay, since every Cloud KMS location works for Claude CMEK. If latency matters to you, `us-east5` and `us-central1` are the lowest-latency choices, and a fresh ring there takes one command:

```bash
gcloud kms keyrings create <your-keyring-name> \
  --project=<your-project-id> \
  --location=<region>
```

The existing key is usable too, but add the organization label before anything else. `<ORGANIZATION_UUID>` is your Anthropic organization ID in lowercase, and this command keeps the key's other labels:

```bash
gcloud kms keys update <your-key-name> \
  --project=<your-project-id> \
  --location=<region> \
  --keyring=<your-keyring-name> \
  --update-labels=anthropic-org-<ORGANIZATION_UUID>=true
```

Should you create a new key instead, label it at creation by passing `--labels=anthropic-org-<ORGANIZATION_UUID>=true` to `gcloud kms keys create`, or by clicking **Additional settings** and **Add label** in the Google Cloud console.

Next comes access for Anthropic's service account, `anthropic-cmek-client-us@gcp-anthropic-cmek-clients.iam.gserviceaccount.com`. It gets two roles on the key. The console calls them Cloud KMS CryptoKey Encrypter/Decrypter and Cloud KMS Viewer; in gcloud they are `roles/cloudkms.cryptoKeyEncrypterDecrypter` and `roles/cloudkms.viewer`, each applied by its own `gcloud kms keys add-iam-policy-binding` call. In the **Grant access** dialog, check that **Resource** names the key and not the key ring or project.

Finish by running `gcloud kms keys describe <your-key-name>` with the same `--project`, `--location` and `--keyring` values plus `--format="value(name)"`. It prints `projects/<your-project-id>/locations/<region>/keyRings/<your-keyring-name>/cryptoKeys/<your-key-name>`, the string required when the key is added in Claude.